"We run on AWS" was all that the brief said when a contractor began a tool that reads photos of parking signs with Claude. That sentence is not enough to design the image handling, because the AWS offerings differ for Claude vision.

| Offering | Availability | Platform-specific conditions |
|---|---|---|
| Claude Platform on AWS | stable | none listed |
| Amazon Bedrock | stable | base64 sources only, 5 MB per image (base64-encoded), lower total request size |
| Amazon Bedrock (bedrock-runtime) | stable | base64 sources only, 5 MB per image (base64-encoded), lower total request size |

The contractor should find out which of the three the client uses. On either Bedrock offering, every sign photo has to be base64-encoded into the request body and kept within the size limits, with no URL or Files API `file_id` sources. Claude Platform on AWS carries no such note.